**`BetaManagedAgentsWorkflowRunResult` and `BetaManagedAgentsWorkflowRunPhase`**

`BetaManagedAgentsWorkflowRunResult` describes how a workflow run ended in the beta Claude Managed Agents API. It is a union with three variants: Completed, Error and Stopped. A separate object type, `BetaManagedAgentsWorkflowRunPhase`, represents a phase that a workflow run's plan declares. One type concerns the run's ending, and the other concerns its plan.

```
BetaManagedAgentsWorkflowRunResult =
  BetaManagedAgentsWorkflowRunResultCompleted
  or BetaManagedAgentsWorkflowRunResultErrorObject
  or BetaManagedAgentsWorkflowRunResultStopped
```